The `stream` request in the DevTools Network tab is what to inspect when nothing ever arrives in the assistant-ui × Claude Managed Agents quickstart; it should be a pending `text/event-stream`. A milder symptom, a sent message with no streaming and no error, likely means the streaming gate (per-organization enablement of token previews) is off, and replies still arrive whole. If a chart never renders and the session is stuck idle, the `show_chart` result never went out because the tab was closed. Re-opening the chat fixes it, as the controller answers pending custom tools on attach.